A developer at a library-catalog vendor has two cloud environments to connect to Anthropic, since both send user profile IDs (identifiers for individual end customers) on Claude requests. One is a Google Cloud project using Claude Models on Google Cloud (Google managed). The other is an AWS account using Amazon Bedrock, for which the company wants Enterprise Frontier Safeguards. Do both begin in the same place?

They don't. The Google Cloud project follows the usual route: an admin or owner of the organization that creates the user profiles opens **Linked accounts** in Anthropic's Verification Portal at `portal.anthropic.com` and starts linking there.

The AWS account is the exception. When Enterprise Frontier Safeguards or zero data retention (ZDR) is wanted for an AWS account, its link is always started from AWS, and the Anthropic account team explains how. Choose the route before starting, because the vendor can't unlink an account itself.